To turn on an existing workload identity federation rule for one of an organization's workspaces through the Claude API, send a POST request to the rule's `workspaces` path:

```
POST /v1/organizations/federation_rules/{federation_rule_id}/workspaces
```

This beta operation is named Add Federation Rule Workspace. Its job is to create the enablement that links the rule to the chosen workspace. An `org:admin` OAuth access token is required, and an Admin API key cannot be used in its place.